**Q: I'm building a format-conversion command for Claude Code and find it easier to show than to describe. Is there a pattern for that?**

There is one called "example-driven documentation" in the plugin-dev plugin's command-development skill (`documentation-patterns.md`, in Anthropic's claude-plugins-official repository). It puts examples first. A brief "What This Does" statement comes at the top, followed by examples that show the Input, the Command and the resulting Output. In the sample, `/transform data.json yaml` turns `data.json` into `data.yaml`. A further example adds option flags: `/transform data.json yaml --pretty --sort-keys` yields formatted YAML with sorted keys. Only after the examples does the command process the user's own positional arguments, `$1` and `$2`:

```markdown
## Your Transformation

File: $1
Format: $2

[Perform transformation...]
```